**Does Anthropic generate the CMEK key and send it to me?**

*I'm waiting to receive a key from Anthropic so I can store it somewhere safe. Is that how it works, and where should I put it?*

It goes the other way around. With customer-managed encryption keys (CMEK), you are the one who creates the key, and you do it inside your own key service. Anthropic then uses that key to encrypt certain data at rest, while the key stays under your control.

The key can be held in one of three services:

- AWS KMS
- Google Cloud KMS
- Azure Key Vault

Your Claude product can narrow the choice. Claude Models on Google Cloud (Anthropic managed) uses Google Cloud KMS keys, and Claude Platform on AWS uses AWS KMS through its own setup.